InvokeModel, the Amazon Bedrock API behind the `bedrock-runtime` endpoint, takes its list of Claude betas from the request body. The field is an array called `anthropic_beta`, and each entry is a beta name, as in `"anthropic_beta": ["compact-2026-09-04"]`, which names the beta for compaction on demand. The API does not read beta names from a header. Both the Anthropic SDK and Anthropic's `ant` CLI call InvokeModel on this endpoint, so the rule covers requests from either tool.